**Worked example: a team check-in with the Polly plugin for Claude**

Suppose a team lead has added Polly, a plugin from the Claude marketplace, and wants to learn how a recent project went for the team. Polly's listing says that a user can create polls, surveys, recurring standups, live Q&A, team check-ins and other interactive experiences, and then retrieve and analyze the results, all without switching between tools. The steps below map the lead's task onto the capabilities that the listing claims.

1. **Prepare.** The lead asks for help with wording. Polly can help draft questions, activities and engagement formats.
2. **Pick a format.** A team check-in suits this case, though the plugin can equally create a poll, a survey or a quiz. A lead who wanted something ongoing could use it to run a recurring standup or a pulse workflow, and one who wanted the team to ask the questions could use its support for Q&A and interactive participation.
3. **Collect.** Once teammates have answered, the lead has the responses and results retrieved.
4. **Interpret.** The lead asks for a summary of the feedback and for the themes that run through it.
5. **Act.** Finally, the responses are turned into clear insights and next steps, which is another capability on the listing.

The plugin's listing also names its twelve tools: `search_templates`, `draft_polly`, `get_draft`, `cancel_draft`, `create_polly`, `update_polly`, `send_reminder`, `list_pollys`, `get_polly`, `get_polly_results`, `close_polly` and `reopen_polly`.